Anyone who wants to see the code behind the agent skills that ship with Claude for Teachers, or the evaluation framework that goes with them, can find both in one GitHub repository under the anthropics account. Its README carries the heading "Agent Skills for K-12 Teachers", and the repository's name is anthropics/k12-teacher-skills.